# Case comparison: four organizations, four sign-in arrangements

Each organization below runs an MCP tunnel in Claude Enterprise and wants to add an MCP server as a custom connector. They differ in the OAuth authorization server that members sign in through. Extra handling is triggered when that server is inside the organization's network or has a source-IP allowlist that blocks Anthropic. From there, the presence of a tunnel route and of split metadata decides the procedure.

**Organization A** uses an authorization server outside its network that doesn't block Anthropic. The standard steps apply. An Owner goes to **Organization settings > Connectors**, clicks **Add** or **Add connector**, takes the custom connector option, and selects **Web** if the dialog wants a type. After entering the URL, checking or entering the name, and choosing authentication settings, the Owner clicks **Add** with **Tunnel OAuth configuration** left off.

**Organization B** hosts its authorization server internally and has given it no route on the tunnel. It sets up OAuth sign-in instead of following the standard steps.

**Organization C** has an allowlist that blocks Anthropic. Its authorization server has a route, and there is no split metadata. It sets the **Tunnel OAuth configuration**, which also takes the place of the standard steps.

**Organization D** has an internal authorization server with a route and split metadata. It ends up on the same steps as A, after one check. The engineer opens the MCP server's `/.well-known/oauth-protected-resource` and looks for the route's hostname in `authorization_servers`. If it is listed, the Owner proceeds. If it is missing, the engineer edits that document first, because sign-in can otherwise fail.

A and D finish in the same dialog with the option off, while B and C each use a replacement procedure.